# How to download an artifact version's text with curl through the Compliance API

These steps use the Download artifact content endpoint of the Claude API's Compliance API from a shell.

**1. Put the artifact version ID in a variable.** The endpoint's `artifact_version_id` path parameter takes a tagged ID, meaning an identifier whose prefix names the kind of object, as in `claude_artifact_version_abc123`. Substitute the ID of the version that you want:

```bash
export ARTIFACT_VERSION_ID=claude_artifact_version_abc123
```

**2. Make the key available.** The command below reads it from an environment variable named `ANTHROPIC_COMPLIANCE_API_KEY`, so set that variable before continuing.

**3. Send the request.**

```bash
curl https://api.anthropic.com/v1/compliance/apps/artifacts/$ARTIFACT_VERSION_ID/content \
    -H 'anthropic-version: 2026-10-21' \
    -H "Authorization: Bearer $ANTHROPIC_COMPLIANCE_API_KEY"
```

What comes back is the full text of that artifact version.

**4. Check the headers against the endpoint's definition.** Two headers are listed for Download artifact content. The first, `anthropic-version`, is a string and carries no optional marking; the command sets it to `2026-10-21`. The second, `x-api-key`, is an optional string.

You will not find `x-api-key` in the command above. It matches Anthropic's reference example for this endpoint, which leaves that header out and passes the compliance key as a bearer token in `Authorization: Bearer $ANTHROPIC_COMPLIANCE_API_KEY`. Keep the double quotes around that header so that the shell expands the variable. The version header contains no variable, so single quotes work there.